**Which files can an agent reach by default?**

The directory that an agent is run from, together with all of its subdirectories, makes up the default file access in the Claude Agent SDK. A developer who wants an agent to work on an existing codebase can therefore run it from that project's folder. No special directory is required, because the SDK, in both Python and TypeScript, runs from any folder.